**Web search** and **Web fetch** under **Built-in tools** are per-user settings in Claude Desktop on third-party (3P). They are found at **Plugins > Your plugins > Show all**, or through the message box's **+** menu, then **Plugins**, then **Connectors**. Each covers the user's sessions in the Claude and Code tabs. **Default** lets the organization's configuration and the session's permission mode decide whether Claude asks first. **Always ask** prompts before each call, even in Auto mode. **Blocked** keeps Claude from using the tool. A user can tighten the administrator's configuration but can't loosen it.